A span, in OpenTelemetry tracing for Claude, is one step. A model request is an example of a span, and so is a tool use. The larger unit is the trace, the full record of one request as it moves through a system, and spans are the steps within it. When SDK tracing and API tracing are both set up, spans from the Anthropic SDK and from the Claude API share one trace.